Before letting Claude Code touch the login code, Kofi always wants a plan he can review. His routine takes two steps: he switches the session into plan mode, then types out what he wants planned. He does this a dozen times a day.

He can fold both steps into one line. Claude Code 2.1.72, released on March 10, 2026, added an optional description argument to the `/plan` command. With a description after it, the command enters plan mode and starts immediately on that task:

```
/plan fix the auth bug
```

The text after `/plan` is the task Kofi would otherwise have typed as a separate message. The argument is optional, so the command can still be entered without one. He needs version 2.1.72 or later, which `claude --version` confirms.